**Decision guide: which Claude model to start with**

**Step 1. See what your plan offers.** Your Claude plan sets your model list and your usage limit. On Free you have Haiku and Sonnet. A paid plan adds Opus along with more headroom. How you get Fable depends on the plan, and some plans run it on usage credits. If you use Claude at work, your admin can also decide which models show up in your model menu.

**Step 2. Find your default.**

- *You are on Pro, Max, Ultra or Team.* Claude Opus is the default model on these plans. Anthropic recommends Opus as the starting point for most coding and knowledge work. Move up or down from it according to the scope and complexity of your work and how much cost and speed matter to you.
- *Your plan or organization starts you on Sonnet.* Begin with Sonnet. When a result disappoints, raise the effort level first. Effort is the setting in the model menu that signals how hard the model should work. Switch to a more capable model only if the result still falls short after that.

**Step 3. After some time on Opus, look at the pattern.**

| What you observe | What to try |
|---|---|
| Opus easily handles everything you give it | Sonnet may also be a great fit |
| Your hardest projects fall short at default effort | Raise effort on Opus |
| Your hardest projects still fall short after raising effort on Opus | Run the same task on Fable and compare the results |

The model to settle on is the one that fits how you usually work.